**Create Enrollment URL and Create Action URL (Claude API beta)**

Create Enrollment URL is a Claude API beta endpoint that makes a link for the end customer behind a user profile, the record under which that customer is registered. The link sends the customer to the Verification Portal from Claude Platform on AWS. Create Action URL also makes a link, one that sends the profile's end customer to the Verification Portal. Both are POST requests.

```
POST /v1/user_profiles/{user_profile_id}/enrollment_url
POST /v1/user_profiles/{user_profile_id}/action_urls
```